A new hire on a mobile team picks a repository for a Claude Code cloud session, and the session fails to start with `This runner couldn't read`. The company runs these sessions in a self-hosted environment, meaning on runner processes deployed inside its own network. The feature is in public beta on Team and Enterprise plans.

The message means the runner asked the git host for the repository with its own git credentials and got a not-found answer. Either the repository doesn't exist, or those credentials can't reach it.

The fix depends on the role:

- **The person who started the session** checks whether the repository exists. If it doesn't, they start a new session with the right one. If it does, they ask the runner's administrator to grant access, then start a new session.
- **The runner's administrator** gives the runner's git credentials read access to the repository, then starts a new session.